A night-shift inspector logs a defect on an evening when the shared quality dashboard cannot be reached. She still gets a page back in the conversation, and she wonders how far back its tracking goes.

In the Claude for Manufacturing plugin this is a fallback run: the publish tools were unavailable or a call failed, so the skill hands over the page in the conversation. The Quality Register's banner normally states the date of the oldest stored record, and the plugin's live-dashboard rules say that date is never dropped. With no register to read the oldest record from, the banner says *"since [date unknown: the register was not reachable this run]"*. The sentence keeps its usual shape on purpose. A reader always sees that a start date exists, and either what it is or why it is missing.